**Q: I seem to remember the Fibery plugin for Claude has tools for converting fields, not just creating them. Correct?**

Correct, the plugin's tool list in the Claude marketplace includes both kinds for working with fields in a Fibery workspace. The field-creation tools include:

```
create_primitive_fields
create_relation_fields
create_formula_field
create_multi_select_fields
create_files_fields
```

The field-conversion tools include:

```
convert_date_fields
convert_formula_field
convert_number_fields
convert_relation_fields
convert_select_fields
```

Relation and formula fields show up in both groups. Note the spelling of the formula tools: `create_formula_field` and `convert_formula_field` are singular, while the other eight names end in `fields`.